Deciding which parts of the network Claude Code can reach falls to the organization's platform lead in a Claude Enterprise deployment, because that person owns Claude Code's managed settings. An administrator planning which applications Claude can access through connectors should bring up network reach at the same time. The control itself is the list of allowed domains for the sandbox of the sandboxed Bash tool.